A furniture marketplace rewrites thousands of product descriptions every night by submitting them to Claude as one bulk job. The developer is moving this work to a workspace where Anthropic doesn't retain prompts and responses, and asks whether the bulk submission will keep working.

The bulk route is the Batch API, and the workspace uses Enterprise Frontier Safeguards (EFS), the beta Zero Data Retention (ZDR) offering. EFS supports the Batch API only partly. Some organizations can't use it in an EFS workspace at all, so the developer first checks whether the marketplace is one of them. Where batches do work, they aren't eligible for ZDR.

A fallback exists in either case: send each request on its own through the Messages API. The nightly job can loop over the descriptions and submit one Messages API request per product.